The `enabled` setting on `web_fetch` and `web_search` controls whether a Claude Managed Agents agent can use those two web tools. It should be true only when the job, as it was described, needs the web. A general-purpose or open-ended job does not qualify, and both tools stay off for it; whoever builds such an agent for a user should explain how to switch them on. The Go SDK exposes the setting as the `Enabled` field, here turned on for search:

```go
{OfWebSearch: &anthropic.BetaManagedAgentsWebSearchToolConfigParams{Enabled: anthropic.Bool(true)}},
```